`bid_decision_state`, together with each line's `line_bid_decision`, is where the quote-build skill in Claude for Manufacturing tells Claude to read the bid decision, and never from context. A value of `declined` blocks the whole inquiry or the single line, which is listed as not quoted by the estimator's decision; reopening it counts as a new decision. A value of `draft`, or a set `bid_decision_reset`, means no ruling covers the item. Claude then quotes only if told to during the run and records on the quote that it proceeded on an unconfirmed recommendation.